`create_chart_index()` is the Python function that the initiating-coverage skill tells Claude to run in Step 5 of Task 4 (Chart Generation). The skill belongs to the equity-research plugin in Anthropic's financial-services repository. The function writes a text file, `chart_index.txt`, which lists the 4 mandatory charts, the 25 required charts and the 10 optional charts for the equity research report. It opens the file and writes the header this way:

```python
with open('chart_index.txt', 'w') as f:
    f.write("CHART INDEX FOR [COMPANY] EQUITY RESEARCH REPORT\n")
    f.write("=" * 60 + "\n\n")
```